**Q: My understanding is that I can initialize the Zoom Probe SDK with just a `Prober` and skip the `Reporter`. Is that correct?**

Yes, that is correct. In the lifecycle described by the probe-sdk skill of the Zoom plugin for Claude, a partner-built plugin in the anthropics/knowledge-work-plugins repository, initialization is the first of five steps and begins by creating a `Prober`. Creating a `Reporter` is marked optional, and its use is for standalone feature or basic reports.

```js
const prober = new Prober()
const reporter = new Reporter() // optional
```

An app that wants those standalone reports includes the second line, and an app that doesn't can leave it out. The next lifecycle step covers media permissions and devices.